The plan for Friday afternoon at a board-game publisher is simple: generate a fresh token, reuse the existing `values.yaml`, and bring the connection between Claude and the rules database up to date. Then the developer notices that the installed chart version begins with `3.0.0-alpha`.

That version changes the plan. For MCP tunnels in Claude Enterprise, a `3.0.0-alpha` release uses different values and different image names, so it has its own upgrade path. Contact the Anthropic account team for the steps, and do it before creating a token or upgrading anything.

The tunnel itself survives the move: it keeps its ID, domain, and connectors. The upgrade can cut long calls, so the publisher schedules it for a time when designers aren't running lengthy lookups.